A .NET application written in C# can send a prompt to Claude Opus 5.6 by wrapping the text in a `UserMessageParam`, setting `Model` and `MaxTokens`, and awaiting a Messages API call. Two `using` lines bring in the needed namespaces.

```csharp
using Anthropic;
using Anthropic.Models.Messages;

var client = new AnthropicClient();
var reply = await client.Messages.Create(new()
{
    Model = Model.ClaudeOpus5_6,
    MaxTokens = 1024,
    Messages = [new UserMessageParam { Content = "Write a short welcome email" }]
});
Console.WriteLine(reply);
```

These types come from the Anthropic C# SDK, the NuGet package `Anthropic`, added through `dotnet add package Anthropic`.